The `/legal-clinic:build-guide` skill in Anthropic's legal-clinic plugin is meant to help a supervising attorney author a guide in 5–10 minutes per practice area. A guide is the file that configures the plugin's student-facing skills. Having several is fine, with one for each practice area the clinic covers, and running the same command again is how a supervisor revises an existing guide.